To learn that a streamed Claude Messages API response finished on a tool call, a client has to read near the end of the stream. The opening `message_start` event shows `stop_reason` as `null`, so it cannot answer the question. The value `tool_use` shows up after the content blocks, alongside an output token count such as `"usage":{"output_tokens":89}`, and ahead of the final `message_stop`. The event that delivers both values is `message_delta`.